To find out whether a Claude API response contains a compaction block, a Go program inspects the response's content blocks one at a time. This applies to requests sent with `client.Beta.Messages.New` and the `compact-2026-01-12` beta. With the Anthropic Go SDK, `block.AsAny()` exposes the concrete variant of each block, and a successful type assertion to `anthropic.BetaCompactionBlock` identifies the match.

```go
for _, block := range resp.Content {
    _, ok := block.AsAny().(anthropic.BetaCompactionBlock)
    if ok {
        fmt.Println("compaction block")
    }
}
```